**The Recording Download Pipeline in the Zoom Plugin**

The partner-built Zoom plugin for Claude, kept in the GitHub repository anthropics/knowledge-work-plugins, includes in its general skill a use case called the Recording Download Pipeline. It describes how to copy Zoom Meeting cloud recordings automatically into storage that you control, such as Amazon S3, Google Cloud Storage (GCS) or Azure Blob. The plugin names three reasons for building one: compliance, cost management and integration with existing media workflows.

Two mechanisms do the work, and each corresponds to one of the plugin's skills. A webhook is an HTTP call that Zoom makes to your endpoint when an event occurs, and the `webhooks` skill covers receiving these recording events. The `zoom-rest-api` skill covers downloading the recordings. The architecture therefore has three stages in a line: Zoom cloud recording first, a webhook handler in the middle, and your own storage, such as S3 or GCS, at the end.

The workflow has five steps. A meeting ends and its cloud recording completes. Your endpoint then receives the `recording.completed` webhook. Next you download the recording through the API, and after that you upload it to your storage. The fifth step, deleting the recording from the Zoom cloud, is optional and comes after a successful upload.

The plugin warns against confusing this pipeline with Video SDK BYOS, short for Bring Your Own Storage. With BYOS, recordings are saved directly to S3 and are not downloaded through Zoom servers. In the download pipeline, the recording exists first in the Zoom cloud and is then fetched. For true BYOS, the plugin directs readers to its `zoom-video-sdk` skill.